**Q: I want one authentication method across Claude Platform on AWS and both Bedrock flavors. Possible?**

Yes, if that method is AWS IAM with SigV4. It is accepted by Claude Platform on AWS, by Amazon Bedrock `bedrock-mantle`, and by Amazon Bedrock `bedrock-runtime`.

API keys are the alternative on all three, but the key type splits by product. Claude Platform on AWS takes a Claude Platform on AWS API key. The two Bedrock offerings take an Amazon Bedrock API key. A team that prefers keys and calls both products therefore deals with two kinds of key, while IAM (SigV4) is the one method the three offerings have in common.